Before hosting agent sessions in your own sandbox through a Google Cloud project, account for one piece you have to build and one feature you give up. The piece to build is the worker, since no pre-built worker is supported. The feature is memory stores (beta), which require the session to run in a cloud environment instead. Both restrictions apply to the self-hosted sandboxes (beta) of Claude Managed Agents on Claude Models on Google Cloud (Anthropic managed), the Claude API that Anthropic runs and you reach through Google Cloud.